Sales reps at a solar installer want a three-slide pitch for each prospect. The Go service currently asks Claude for an outline and assembles the slides with home-made code. Claude Platform has an Anthropic-provided Agent Skill with the id `pptx` that suits a request like "Create a 3-slide presentation." The Anthropic Go SDK describes it with one `anthropic.SkillParams` entry:

```go
skills := []anthropic.SkillParams{
    {Type: anthropic.SkillParamsTypeAnthropic, SkillID: "pptx", Version: anthropic.String("latest")},
}
```

`Type` marks the skill as Anthropic's, `SkillID` picks which one, and `Version` is wrapped in `anthropic.String`, here with the value `"latest"`. The slice goes into the request's `Container` as `OfContainers: &anthropic.ContainerParams{Skills: skills}` on the non-beta `client.Messages.New`, with a model such as `claude-opus-5-6`. A code execution tool has to be present in the same request, and the finished deck is fetched by its `FileID` with `client.Files.Download`.